**We want Claude to answer questions from our own pile of product manuals. Is there training on how to build the search part properly, beyond a toy demo?**

What you describe is retrieval-augmented generation (RAG), in which an application retrieves relevant text and supplies it to the model. The Claude Academy course "Building with the Claude API" has a part named "RAG and Agentic Search" that serves as an implementation guide for production RAG systems. Four topics make up its coverage: text chunking, embeddings, hybrid search with BM25, and multi-index architectures. The course as a whole assumes proficiency in Python, basic JSON knowledge and an Anthropic API key. Its page also notes that the course is retiring soon.